Ingrid's install script returns a status note whenever a repository joins a Claude Code session. When she types `/add-dir`, Claude answers with a comment about it unprompted. When her SDK client adds the repository, she sees nothing at all.

Both results are expected for DirectoryAdded, the hook event for working directories added mid-session. Claude Code surfaces the hook's output according to the `source` of the add.

For `slash_command`, meaning `/add-dir`, a hook that returns a `systemMessage` value or fails causes Claude to read that value and the failure count, then reply without waiting for another prompt. Ingrid sees only that reply; the complete failure output is written to the debug log.

For `register_repo_root`, the SDK control request, both the `systemMessage` and any failure output go only to the debug log, so that is where she should look.